Worried that a spending limit would wipe out half-finished work, the developer of a spreadsheet-cleanup tool for bookkeepers plans to copy every intermediate file out of the agent's workspace after each step.

Hitting the limit does not destroy that workspace. When a Claude Managed Agents session reaches its session budget (the spend ceiling set at creation), the platform stops issuing new model requests and the session goes `idle` with `stop_reason: budget_reached`. It is paused, not terminated, and both its history and its sandbox are preserved.

Getting it moving again takes a budget update. No event resumes the session, and a `user.message` returns a 400. Once the cap is changed to a value above the list cost already consumed, or the budget is removed with `budget: null`, the paused work resumes automatically. Removal is permanent for that session, so changing the cap suits a tool that still wants a limit.